**Surfaces covered by `permissions.denyInsteadOfPrompting`**

`permissions.denyInsteadOfPrompting` makes Claude Code v2.1.319 or later deny calls that would otherwise prompt. It applies in `-p` runs, interactive terminal sessions, the VS Code extension, local sessions and SSH sessions in the Desktop app, subagents, and agent teams. For a single non-interactive run, pass `--permission-prompts none` with `-p` instead:

```bash
claude -p "Summarize this project" --permission-prompts none
```